**Which fields to fill when registering an Azure key with Claude**

One field stays blank when you register an Azure Key Vault key as a customer-managed encryption key (CMEK): **Client ID**. The Azure values that you do enter are **Tenant ID**, **Key name** and **Vault URI**, after confirming that the key has the **Organization tag** displayed in the dialog box. You reach these fields after typing a **Display name** and choosing **Azure Key Vault**. On Claude Platform and Claude Enterprise alike, the button that opens this flow is **Add key**.